**Q: Claude Code Action: which permission strings cover commenting, editing files and git?**

The Claude Code Action solutions guide lists four common tool permissions:

- PR comments: `Bash(gh pr comment:*)`
- Inline comments: `mcp__github_inline_comment__create_inline_comment`
- File operations: `Read,Write,Edit`
- Git operations: `Bash(git:*)`

The guide's example workflows pass these strings through `--allowedTools` inside the `claude_args` input. Its documentation sync workflow, which updates API docs and commits them to the pull request branch, combines the file and Git permissions:

```yaml
claude_args: |
  --allowedTools "Read,Write,Edit,Bash(git:*)"
```

The guide's review workflows use the two comment permissions instead, with `gh pr comment` for top-level feedback and the inline comment tool for specific code issues.